One user profile, the API record that sets an application's requests apart, can cover an entire application when the company keeps the key and bucket and its product isn't promptable. A promptable product is one that takes open-ended prompts from end users and returns open-ended output. On Claude Platform, this Enterprise Frontier Safeguards (EFS) path involves no check of customer eligibility. Cloud platforms differ: there, Claude Platform on AWS included, the first step is to ask the account team. EFS for customer traffic is in beta.